# Troubleshooting: streamed output token totals come out too high

**Symptom.** A usage report for an application that calls the Claude Messages API looked correct until the team added `"stream": true` to its requests. Since then, some responses show more output tokens than expected.

**Background.** With `"stream": true`, the response is delivered incrementally as server-sent events (SSE). Every event has a named type and a JSON payload. A stream opens with `message_start`, which holds a `Message` object whose `content` is empty. Content blocks follow, each made of `content_block_start`, one or more `content_block_delta` events and `content_block_stop`. After the blocks come one or more `message_delta` events with top-level changes to the final `Message`, and `message_stop` closes the stream.

**Cause.** The reporting code adds up `usage.output_tokens` across `message_delta` events. Those counts are cumulative: each is a running total, not an increment. If one stream sent two such events reporting 9 and then 15, the total would be 15, while the summing code would record 24.

**Fix.** Overwrite the stored value instead of adding to it, and read each field from the event that supplies it. Two events from a Claude Opus 5.6 stream show where the fields live:

```sse
event: message_start
data: {"type": "message_start", "message": {"id": "msg_1nZdL29xx5MUA1yADyHTEsnR8uuvGzszyY", "type": "message", "role": "assistant", "content": [], "model": "claude-opus-5-6", "stop_reason": null, "stop_sequence": null, "usage": {"input_tokens": 25, "output_tokens": 1}}}

event: message_delta
data: {"type": "message_delta", "delta": {"stop_reason": "end_turn", "stop_sequence":null}, "usage": {"output_tokens": 15}}
```

The report should take `input_tokens` (25) from the opening message and `output_tokens` (15) from the latest `message_delta`.

**Related bug.** A logger that records `stop_reason` from `message_start` stores `null`. The final value, here `end_turn`, is inside the `delta` of `message_delta`.